A museum's membership coordinator is drafting an email that asks readers to renew, buy exhibition tickets, follow two social accounts and take a survey. Every request has a button of the same size, and she wonders whether that is too much.

Anthropic's marketing plugin, in the knowledge-work-plugins GitHub repository, answers this in its `content-creation` skill. A call to action (CTA) is the prompt telling a reader what to do next, and the skill's rule is "One primary CTA per page or email — too many choices reduce conversions". A conversion is a reader completing the requested action. The skill's email guidance adds that the primary CTA should be visually distinct.

To follow it, the coordinator would decide which action matters most for this email, perhaps renewal, and make that the single primary button. The same rule applies to a web page.